# The Morning Production Report in Claude for Manufacturing

According to the skill file for `daily-production-report`, every plant runs a morning production meeting, and somebody spends 60 to 90 minutes beforehand assembling the same report by hand out of the same four or five exports. The skill produces that report. It belongs to the Claude for Manufacturing plugin in the anthropics/claude-plugins-official GitHub repository, whose README describes the plugin as a reference implementation that is not actively maintained or monitored.

The report has six main parts. Output is set against plan by line, cell and product. OEE (overall equipment effectiveness) appears with its three components, availability, performance and quality, shown separately. The downtime log is ranked twice, once by minutes and once by frequency. Scrap and downtime are priced in dollars, and the rate assumption behind the price is stated. Week-over-week movers follow, and then the exceptions that need a decision today.

Each significant exception comes with a proposal of limited scope. The skill drafts one specific reschedule or changeover move and traces its consequences. It never offers a re-optimised day, and the move remains a draft that is not applied.

The skill is meant to be used when someone says any of these things:

- "morning report"
- "production report"
- "how did we do yesterday"
- "what's our OEE"
- "downtime report"
- "what's late"
- "what do I take into the production meeting"